**Q: In plugin-dev's config-driven hook example, what happens if a key is missing, or the whole JSON file isn't there?**

Both cases end at the same defaults. The example Claude Code hook script in the plugin-dev hook-development reference handles a missing key with jq's `//` fallback operator and a missing file with an `else` branch:

```bash
CONFIG_FILE="$CLAUDE_PROJECT_DIR/.claude/my-plugin.local.json"

# Read configuration
if [ -f "$CONFIG_FILE" ]; then
  strict_mode=$(jq -r '.strictMode // false' "$CONFIG_FILE")
  max_file_size=$(jq -r '.maxFileSize // 1000000' "$CONFIG_FILE")
else
  # Defaults
  strict_mode=false
  max_file_size=1000000
fi
```

When the file exists but lacks `strictMode`, jq supplies `false`, and when it lacks `maxFileSize`, jq supplies `1000000`. When no configuration file exists, the script sets `strict_mode=false` and `max_file_size=1000000` directly.